**Q: I assumed every enforcement action and settlement gets flagged as material in the claude-for-legal feed watcher. Is that right?**

No. The reg-feed-watcher skill in the regulatory-legal plugin of Anthropic's claude-for-legal repository sorts enforcement actions by how close they are to you. An action that matches your sector is classified as material. One that matches only a related practice is review-worthy, and one that matches neither is marked FYI or skipped. Settlements follow a separate test. A settlement that rests on a novel theory or involves a big number is review-worthy, while a routine settlement is skipped.